A wedding videographer has a folder of raw footage from last season that is eating most of the disk on her Windows desktop. She wants the files made smaller, and she would like to ask her AI agent to handle it instead of working through them herself.

The Claude marketplace on claude.com lists a plugin for this job, VideoRecompress Studio. It lets an AI agent use VideoRecompress Studio on a Windows PC to shrink video files with H.265 or AV1, two video compression formats, and with GPU encoding, meaning encoding done on the graphics card. It can work on one file or a whole folder, so her entire season fits in one request. According to the listing, it runs locally on the user's files. To set it up, she opens the plugin's page and selects Add to Claude.